One consolidated wrapper reference page makes up the whole captured API reference for the Unreal Engine wrapper of the Zoom Meeting SDK. Alongside it, the covered documentation includes five items: a get-started page, an integrate page, PKCE auth, error codes and the reference landing page. This inventory is reported by the Meeting SDK Unreal Guide in the partner-built Zoom plugin, found in Anthropic's `knowledge-work-plugins` repository.